**Terraform wants a new skill version though no file was edited**

A plan that proposes a new skill version, with your files untouched, can mean that somebody published a version without Terraform. The Anthropic Terraform provider then offers to publish the files declared in your `anthropic_skill` resource as a new version, which happens on the next apply. Don't expect a file diff, because the plan can't display what changed in the skill's files. The sign of this case is a warning in the plan output: "Skill changed outside Terraform".